Mounting a public GitHub repository into a Claude Managed Agents session without supplying a token has been supported by the Anthropic CLI (`ant`) since release 1.32.0 of 2026-09-10. The field that may be omitted for such a repository is `authorization_token`. That release also introduced a tool permissions feature for Managed Agents called auto mode.